A database engineer is documenting every integration his team might enable. For each one he needs an exact inventory of the named operations it offers Claude, spelled as they appear, so teammates can recognize them later.

For CData Connect AI, a hosted platform connecting Claude to enterprise data sources, the Claude marketplace lists twelve tools:

- getTables
- getSchemas
- getProcedures
- getProcedureParameters
- getPrimaryKeys
- getIndexes
- getImportedKeys
- getExportedKeys
- getColumns
- getCatalogs
- execData
- queryData

Ten of the twelve names start with "get," and the remaining two are execData and queryData. Three names end in "Keys": getPrimaryKeys, getImportedKeys and getExportedKeys. Two refer to procedures: getProcedures and getProcedureParameters. The engineer can copy these twelve identifiers into his inventory under CData Connect AI, keeping the capitalization shown.